**Moving from static credentials to short-lived ones**

Short-lived credentials, issued and managed by the native identity service of whichever platform serves the model, are what both approved people and workloads must switch to by December 15, 2026. Any credential that was downloaded, exported, or is otherwise static and long-lived, API keys among them, is then off limits for model access. A customer deployed on several platforms applies the rule to each one. In Anthropic's Cyber Verification Program this is the Credential Management requirement for Defense Access, and the date is its Cutoff Date.